`allowed_hosts` on a `gcp_service_account_key` credential lists the hosts of the Google APIs that Claude calls, for example `storage.googleapis.com`. Google's token host doesn't need to be in the list. With this type of Bundle credential, Claude Tag obtains an access token from Google and attaches it to Claude's request. The type is one of four managed by the Claude Tag API, which is in beta for Claude Enterprise organizations only.